SEP-2575, created on 2025-06-18, argues that stateful Model Context Protocol (MCP) has poor resilience and fault tolerance. If the server instance handling a client session fails, the session state is lost. The client then has to detect the connection failure, re-establish a connection, likely to a new instance via the load balancer, and perform the entire initialization handshake again. The proposal calls this process disruptive and inefficient and says it adds complexity around "resumability".